A design-asset company is moving its storage to a new domain. Its connector, listed in the Claude connector directory as a remote MCP server, lets people upload and download files, and Grace, the engineer running the migration, has to get the new domain recognized and the old one retired.

The setting she needs is **File hosts**. In the developer portal at claude.ai/directory/manage, she opens the connector, selects the **Settings** tab, and goes to **File hosts**. That is where an author adds or removes the hosts that a connector uses for file uploads and downloads. It is separate from listing metadata such as the tagline and icon.

Hosts are subject to Anthropic's approval, so Grace requests the new host ahead of the cutover. Once the migration is finished, she returns to the same place to remove the old host.